**Q: I'm building a Zoom integration with Claude and keep guessing at OAuth scope names for Team Chat. Is there a lookup somewhere, and is there a naming logic?**

Yes to both. The Zoom plugin in Anthropic's knowledge-work-plugins GitHub repository, found at `partner-built/zoom-plugin`, ships a reference file called `skills/oauth/references/granular-scopes.md`. It is a set of tables pairing each Zoom API endpoint with its granular OAuth scopes.

Team Chat scopes in that file follow the shape `team_chat:<action>:<resource>`, where the action is read, write, update or delete. Many endpoints list two forms, a plain scope and the same string ending in `:admin`. Sending a chat message is one example:

```
team_chat:write:user_message
team_chat:write:user_message:admin
```

Some endpoints list only one form, so check the row for each call.